**Q: How does Agent Approval Check decide that a pull request involves an AI agent?**

Agent Approval Check, a GitHub Action in anthropics/claude-code-action, runs a scan whenever a PR is opened, pushed to or commented on. It looks at three places: the PR's commits, its author and its reviews. In them it searches for the agent identities you configured, which can appear as a committer email, a bot login, or an `APPROVED` review submitted by a bot. When none of these turn up, the action posts `success: No agent activity` and stops, so it does not go on to count human approvals for that PR.